Mei maintains an automation for a photo archive whose desktop catalog opens a folder only after two quick presses of the left mouse button. She needs to know which Claude API action expresses that, and where on the screen it lands.

The action is `double_click`, part of the Claude API beta computer toolset. It appears as a `BetaComputerDoubleClickToolUseBlock` with `name: "double_click"` and `toolset_name: "computer"`, and its input type is `BetaComputerDoubleClickInput`. It double-clicks the left mouse button.

The position depends on `coordinate`. When `coordinate` is present, the double-click happens at that (x, y) pixel coordinate. When it is omitted, the double-click happens at the current cursor position. Mei therefore writes her handler with two branches: one for a folder icon identified by its pixel position, and one for the spot where the cursor already rests.